Launch flags such as `--chrome --debug` now carry over into the resume suggestion that Claude Code prints when a session exits. They appear ahead of `--resume`, so the suggestion reflects how the session was originally started. This improvement, made in Claude Code 2.1.317, applies to the exit hint that begins "Resume this session with".